**Design note: an operations service for self-hosted Managed Agents workers**

**Goal.** One service, separate from the worker fleet, watches the work queue of a self-hosted Claude Managed Agents environment and stops sessions on request.

**Platform.** The feature is in beta, with the header `managed-agents-2026-04-01`, on the Claude API, Claude Platform on AWS, and Claude Models on Google Cloud (Anthropic managed). A Google Cloud deployment has extra work: you write the worker yourself, and it calls the Environments Work endpoints. On cloud platforms, other credentials replace the organization API key and the environment key named below.

**Division of duties.** Workers claim items and keep their claims alive. Where the worker helpers are in use, they own that loop and we never call its endpoints directly. The operations service makes two calls:

| Task | HTTP | CLI | Go and C# |
| --- | --- | --- | --- |
| Read queue state | `GET /v1/environments/{environment_id}/work/stats` | `ant beta:environments:work stats` | `client.Beta.Environments.Work.Stats()` |
| Stop a session | `POST /v1/environments/{environment_id}/work/{work_id}/stop` | `ant beta:environments:work stop` | `client.Beta.Environments.Work.Stop()` |

Python, TypeScript and Ruby use `client.beta.environments.work.stats()` and `client.beta.environments.work.stop()`.

**Credentials.** Both endpoints would accept the environment key, but the service uses the organization API key and runs away from worker hosts. `ANTHROPIC_API_KEY` is never set on a worker host, where agent tool calls could reach that organization-wide credential.

**Data retention.** Stopping a session isn't deletion. Sessions are stateful, and transcripts remain until we delete them. Managed Agents isn't eligible for zero data retention (ZDR), apart from self-hosted Managed Agents under Legacy ZDR.